# Quiz with answers: operating self-hosted Claude Managed Agents on `runc`

These questions concern sandboxes on Kubernetes. `runc` is the standard container runtime, under which agents' commands share the node's kernel. gVisor and Kata are the sandboxed runtimes.

**1. Your company has never used self-hosted Claude Managed Agents. What is the first step?**
Contact your Anthropic account team to request access. A member of a Claude Console organization that already has access signs in to the Claude Console at https://platform.claude.com and switches to that organization instead.

**2. You inspect the RuntimeClass named `runc`, the object that selects the runtime and nodes for sandbox pods. Which handler indicates a working setup?**
The handler is `runc`.

**3. How do you find a session's sandbox pod, and which two fields matter?**
Look in the namespace `cma` for the label `anthropic.com/role=sandbox`. In a working setup, `.spec.runtimeClassName` is `runc`, and `.spec.nodeName` is one of the nodes that you reserved for sandboxes.

**4. The install has just moved from `runc` to Kata. Which runtime do the earlier sessions use?**
They still run under `runc`. The same holds after a move to gVisor.

**5. How do you end those earlier sessions?**
Archive them.

**6. A session holds a report in `/workspace` that a teammate wants. Can it be collected after archiving?**
Collect it before. Archiving a session deletes its `/workspace` volume, so the order is to copy out the needed files and then archive.